**Why a Claude Code plugin link belongs in a code block on GitHub**

GitHub displays a Claude Code plugin install link for VS Code as plain text instead of as a link. A code block is the recommended way to present it on that site. The advice covers the Claude Code VS Code extension's `install-plugin` URL, which opens the plugins dialog on one plugin's scope choice and has this form:

```text
vscode://anthropic.claude-code/install-plugin?plugin=code-review&marketplace=anthropics/claude-plugins-official
```